**If I edit the `env` block in my own Claude Code settings while a session is open, do I have to restart?**

For user settings (`~/.claude/settings.json`) and for the managed settings your organization deploys, a running local session picks the edit up. Claude Code applies their `env` values, the environment variables listed under the `env` key, once at startup. It applies them again in a running local session when a saved change alters the merged `env`, meaning the combined result of the `env` blocks across your settings.

A file passed with the `--settings` flag follows a simpler schedule: Claude Code applies its `env` values at startup. To use new values from such a file, start a new session with it:

```bash
claude --settings ./my-settings.json
```